**A `server_tool_use` block came back with no result. Is this a bug?**

*Claude API response contains a `tool_use` block for my client tool and a `server_tool_use` block. Nothing follows the server one. Dropped data?*

Nothing was lost. One Claude API response can hold both a call to a client tool (a tool your code runs, shown as `tool_use`) and a call to a server tool (a tool Claude runs internally, shown as `server_tool_use`) that doesn't yet have a result block. The missing block means that the server call is still unfinished. Its result block shows up in a later response, so your parser should accept a `server_tool_use` block with no matching result in this mixed case and treat the call as pending.